Ingrid's platform team distributes a Claude Code plugin that comes from an internal tool, which Claude Code runs on each developer's machine. She edited the marketplace entry so the tool is invoked with different arguments. Days later, developers say the plugin has stopped changing, although the tool now produces new output.

Her plugin uses a `command` source. When a maintainer changes that source's `command` or switches its `mode`, Claude Code runs the new command only after a user installs or updates the plugin again. Once a user's copy of the marketplace picks up the change, the once-per-session background run of the command also stops for that user. The tool's new output doesn't reach them in the meantime.

Ingrid should tell developers to open the Errors tab in `/plugin`, then run the `claude plugin update` command shown there in a terminal and accept the new command.